Neither the name nor the schedule of a Cowork scheduled task shows up on a remote session in the Claude Enterprise Compliance API. What a session can carry is a `trig_` ID for the task whose run started it, possibly a task that no longer exists. Later runs that continue the session do not alter that ID. A `null` means only that no task is recorded, though one may have started or run there. The list endpoint cannot filter by this field, `scheduled_task_id`.